**Zoom Video SDK, React Native: which events should I handle first?**

Four groups get priority in the Event Handling Pattern example from the Zoom plugin, a partner-built Claude plugin in Anthropic's knowledge-work-plugins repository on GitHub. The first group is session join and leave events together with error events. The second is status changes for users, video, audio and share. Chat events and command channel events make up the third group, and recording and transcription status events make up the fourth. The example recommends sending events from all four groups through a single centralized state handler, with the listeners attached early.